**How many tool calls can one reply hold?**

More than one. Code written for the Claude Messages API shouldn't assume that each response from Claude carries a single tool call, because a response can call several tools. Picture a repository assistant that has a tool for listing packages and another for running a test suite: calls to both could arrive together, and the application has to handle that response as a whole. Claude Platform's name for several tool calls in a single response is parallel tool use.